Two weeks after a regional newspaper moved its website to a new platform, its web editor, Tunde, sees fewer visitors arriving from Google and has to explain the fall to the publisher. The move is the obvious suspect, yet readers might simply be searching less for the paper's topics. The skill built for this question is gsc-click-drop-diagnosis, part of the Google Search Console – Automations.app plugin in the Claude marketplace on claude.com. It investigates a decline in Google Search clicks or impressions. Post-migration changes are within its scope, which fits Tunde's timing, and so are demand, rankings, CTR (click-through rate) and coverage changes. That range matters to him because it includes causes other than the migration. The skill is one of the plugin's 12 read-only Search Console skills.